Programmers at a film festival use an agent to fit two hundred screenings into six venues. The interface has a ticker meant to show what the agent just found and what it will try next, and the developer currently fills it by printing raw tool names.

Claude Fable 5.1 writes short notes of this kind between tool calls, returned as progress-update `thinking` blocks. The `thinking.display` setting decides whether they reach the client:

- `"omitted"`, the default, leaves those blocks empty.
- `"updates"` fills them. It is in beta and needs the `thinking-display-updates-2026-08-18` header.
- `"summarized"` returns them together with summarized reasoning.

For a ticker, `display: "updates"` is the match. The client renders each non-empty `thinking` block as one status line. If the festival staff also want to read the summarized reasoning behind a schedule, `"summarized"` supplies both.